Gardeners send photos of sick plants to a nursery's help agent, which also carries a long list of tool definitions it rarely needs. Prompt caching is already on, and the developer assumes no quality-neutral savings remain.

Input trimming is the next step on the Claude Platform. In Anthropic's measurement it meant two things: resizing images, and using tool search. Tool search lets tools marked `defer_loading` sit behind a search instead of being loaded in full.

Anthropic tested this on Claude Sonnet 5 on August 19, 2026, averaging three runs at list prices. On a 20-issue triage job, caching alone cost $0.57 USD a run and caching plus trimming cost $0.42 USD, a 26% cut. On the long variant, cost went from $1.38 USD to $1.09 USD, a 21% cut. Those figures come from a triage job, so the nursery should measure its own runs.